# Why a token-checking proxy blocks Claude Desktop

A proxy that rejects any request lacking a short-lived token header can shut Claude Desktop out of the Claude apps gateway behind it. The `customHeadersHelper` setting, supported from Claude Code v2.1.341, makes Claude Code run a script and add the header it prints, but that mechanism does not cover every client. The exception is a Claude Desktop session connected through `bootstrapUrl`, which never includes the header and is therefore stopped by a proxy that requires it.